A freelance developer has an hour before a client demo, and her Zoom integration has just stopped signing in. She wants to rule out the obvious causes before she starts reading logs line by line.

The partner-built Zoom plugin for Claude includes a checklist for this moment: the OAuth 5-Minute Preflight Runbook. It lives in the GitHub repository anthropics/knowledge-work-plugins at `partner-built/zoom-plugin/skills/oauth/RUNBOOK.md`. The runbook is meant to be used before deep debugging, because it catches common Zoom OAuth failures fast.

She works through its checks in order: the chosen OAuth flow, the authorize and token endpoints, the exact redirect URI, scopes and app type, and token lifecycle handling. After those come quick probes with copy-and-paste `curl` commands, a decision tree of error codes, and a final check that the flow fits the app type.